A Production Lens Audit is an exercise in Claude Academy's AI Fluency for Creative Work course. It begins with one real project. You break that project into its real stages and, for each stage, name the Time, Effort and Resources it costs. These three costs are the course's production constraints, and listing them stage by stage comes before any AI tool is mapped onto the project.